"Control plane" and "data plane" name the two halves of the recommended division of labor in Claude Managed Agents. The control plane is the creation and updating of agents and environments, and it belongs to Anthropic's `ant` CLI. The data plane is the starting of sessions with the stored agent ID, and it belongs to application code. In a PHP application that follows this split, the code calls `$client->beta->sessions->create` with the stored ID, while the CLI handles create and update operations.